`allowedWorkspaceFolders`, a setting that lists folders, changed for local Code sessions in Claude Desktop v6.28899.2 (2026-11-19) so that Plan mode works. Claude Code's `plans` folder lies outside the listed folders, yet after the change Claude can read plans in it. Claude can also write plans there, and that write access applies in Plan mode.